A developer reviewing a deployed Claude support agent notices that replies are slower than desired and that the service makes API calls it does not need. A single characteristic of the HTTP service, the wrapper around the chatbot's code, addresses both observations, since it can improve how quickly responses come back and cut down on the superfluous calls. That characteristic is caching.